**How your plan shapes how much Claude you get**

How much a person can do with Claude before waiting for a reset depends partly on the plan they are on. Higher limits come with paid plans, and the amounts also vary among subscriptions. This plan-specific amount is the usage allowance, and it differs between Pro, Max, Ultra, Team and Claude's other plans. Two people with similar habits but different subscriptions can therefore reach their usage limits at different points.